A newsletter-layout product still runs on `claude-sonnet-4-6`, and its maintainer assumes that letting it consult a stronger model means first migrating to a newer generation.

That model is already supported by Claude's advisor tool (beta, header `advisor-tool-2026-03-01`), which pairs a working executor model with a higher-intelligence advisor model. Support spans the Fable, Mythos, Opus, Sonnet and Haiku families. The 4.x models on the list are:

- `claude-opus-4-8`
- `claude-opus-4-7`
- `claude-opus-4-6`
- `claude-sonnet-4-6`
- `claude-haiku-4-5-20251001`

Newer supported IDs include `claude-opus-5-6`, `claude-sonnet-5` and `claude-fable-5-2`.

Two supported models don't automatically work together: the executor, set as the request's top-level `model`, and the advisor, set as `model` in the `advisor_20260301` tool definition, must form a valid pair. The maintainer should check model compatibility for the chosen advisor before shipping.